**Microsoft Foundry and Claude Models on Google Cloud compared**

Microsoft Foundry gives access to Claude through Azure-native endpoints, with billing handled by the Azure Marketplace. Claude Models on Google Cloud is the counterpart for Google Cloud customers: the operator is Anthropic or Google, and billing runs through Google Cloud. Each option lets an organization use Claude on its cloud with the account and billing that it already has.